Among the context editing strategies on the Claude API, thinking block clearing is the one that manages thinking blocks left from earlier turns of a conversation. Context editing serves needs that are more specialized than those handled by server-side compaction, the beta feature (Claude 4.6 and later models, and Claude Mythos Preview) that summarizes earlier conversation. On models that keep previous thinking blocks, a block from a completed tool use cycle stays in context unless you clear it with this strategy.